The Quickstart for Claude Platform teaches a developer how to make a first Claude API call in minutes. It is located at https://platform.claude.com/docs/en/get-started. Anthropic lists it among the resources for getting started with Claude, next to Start building with Claude, Choosing a model, Pricing, Model deprecations and the Claude Console. Its subject is the first request itself.